**My MCP Python SDK server ran fine locally with only `transport="streamable-http"`. What code changes does it need on a hosting service?**

On a hosting service, requests arrive over the network, so set `host` and `allowed_hosts` as well. Import `TransportSecuritySettings`, list your public hostname in it, and pass it to `mcp.run()`:

```python
from mcp.server.transport_security import TransportSecuritySettings

security = TransportSecuritySettings(
    allowed_hosts=["rooms.example.com", "rooms.example.com:*"],
)

if __name__ == "__main__":
    mcp.run(
        transport="streamable-http",
        host="0.0.0.0",
        transport_security=security,
    )
```

Replace `rooms.example.com` with your own hostname. The `host="0.0.0.0"` argument opens the server to network requests, and `allowed_hosts` makes the SDK refuse requests sent to any name that isn't listed. These settings don't replace sign-in, which you add before hosting unless every tool is safe for anyone to use.